`client.beta.messages.create` in the Anthropic Python SDK runs a message thread (beta) by hand through its `thread` argument. The first call creates the thread with the full conversation. The second repeats `model`, `max_tokens` and `betas`, drops `system` and `tools`, and points at `first.id`.

```python
client = anthropic.Anthropic()

first = client.beta.messages.create(
    model="claude-opus-5-6",
    max_tokens=1024,
    system="You are a support agent for Acme. Keep replies short.",
    messages=[{"role": "user", "content": "Hi! I have a question about an order."}],
    thread={"type": "create"},
    betas=["message-threads-2026-08-12"],
)

second = client.beta.messages.create(
    model="claude-opus-5-6",
    max_tokens=1024,
    messages=[
        {"role": "user", "content": "How long does standard shipping usually take?"}
    ],
    thread={"type": "continue", "previous_message_id": first.id},
    betas=["message-threads-2026-08-12"],
)
```